**Seeing earlier messages and adjusting width in VS Code**

Reopening a compacted session in Claude Code's VS Code extension, or working in a very long one, can leave earlier messages out of view. Version 2.1.347 (December 14, 2026) supplied a button to recover them, labeled "Show older messages". That release also let people using the new look pick a narrow, medium or wide transcript, through the `claudeCode.transcriptWidth` setting.